**`Command line arguments` as the source of a `/sandbox` error in Claude Code**

`Command line arguments` on the **Setting sources** line of `/status` points to the `--settings` flag. When Claude Code's `/sandbox` command stops with `Sandbox settings can't be changed here` and that source is listed, the fix has two steps:

1. Remove `sandbox.enabled`, `sandbox.autoAllowBashIfSandboxed`, and `sandbox.allowUnsandboxedCommands` from the `--settings` flag.
2. Restart Claude Code.

Those three Bash sandboxing keys are the ones that block `/sandbox` when the flag sets them.